The tool panel of Anthropic's computer-use-best-practices quickstart (claude-quickstarts repository) is a single web page for exercising the agent's tools by hand, with no model in the loop:

```bash
python -m uvicorn dev_ui.tool_panel.server:app --reload
# open http://127.0.0.1:8000
```

Every tool has a form auto-generated from its `input_schema`. The user fills in the fields, sets a countdown delay and hits Run; the delay leaves time to switch focus to the target window before the action fires. A result pane displays the returned JSON along with any screenshot inline.